Allow and deny lists in Anthropic Sandbox Runtime (srt) compare names, which leaves a gap: the party running DNS for a permitted name, or for any label beneath a permitted wildcard, decides which address it points to. To close that gap, the proxy looks up an allowed hostname a single time before a direct dial, drops addresses belonging to a denied set, and connects to one that remains without resolving again. This step is called the resolved-address check.